Installing packages and cloning from GitHub over HTTPS in a Claude Cowork task doesn't require opening every host. One setting level adds common package registries and `github.com` to what shell commands can already reach, namely `anthropic.com` and `claude.com` hosts plus domains entered under **Add a website** or **Additional allowed domains**. On individual plans, set **Which sites to allow** to **Standard download sites only**. For Team and Enterprise organizations, the admin picks **Package managers only** for **Domain allowlist**. Pushing and publishing remain blocked at this level.